The owner of a small consultancy sets up each consultant's laptop by hand. In Claude Desktop's in-app configuration window, he opens **Connectors**, selects the Microsoft 365 server, adds label GUIDs under **Sensitivity labels**, and sets **Effect** to `block`. None of the laptops has a device-management profile, and he wonders whether the block will stay in place.

He can't depend on it. Those steps create the `sensitivityLabels` list for the local Microsoft 365 connector, which blocks files and email carrying the listed Microsoft Purview sensitivity labels. On a device without a device-management profile, the user can edit the configuration and remove the list.

A consultant could therefore delete the list on their own laptop. On such devices the list doesn't reliably keep Claude from labeled content, and the consultancy's own access controls have to do that work.